**Can I just edit the `request` file in place while the Agent Proxy is running?**

Avoid that. The self-hosted Agent Proxy runs `request`, its request hook executable, on each request, so the running proxy would use your edit before you've read and tested it. Install a new or changed hook somewhere the running proxy doesn't use yet.

On a VM, that means a new root-owned hooks folder. In Kubernetes, it means a new ConfigMap. After you read and test the hook there, point `SELF_HOSTED_AGENT_PROXY_HOOKS_DIR` at the new folder, or the pod's mount at the new ConfigMap, and restart the proxy.